**Q: How does Renewal Watcher know when to escalate a contract and who should get it?**

It reads the escalation matrix in the team's playbook. In the Renewal Watcher template from anthropics/claude-for-legal, the `deadline-calculator` worker uses that matrix to decide whether to set `escalation_needed: true` and whom to route to. The `alert-writer` worker, which writes the alert report, loads the `escalation-flagger` skill for formatting. The README says to confirm, before enabling scheduled runs, that the matrix reflects the team's current approval authority. Its examples are who signs off on letting an auto-renewal lapse and who signs off on a renegotiation above a dollar threshold.